Claude Enterprise, when procured through AWS Marketplace, is not an API platform. It is a claude.ai plan, meaning the Claude chat product, and it is managed at claude.ai. Its account and migration behavior differ from those of Claude Platform on AWS, the Claude API platform billed through AWS Marketplace. Direct Anthropic accounts are another distinct product: they cover the first-party Claude API and claude.ai plans billed by Anthropic, managed in the Claude Console and at claude.ai.